Learners interested in Claude Code or Computer Use can find both in the Claude Academy course Claude with Amazon Bedrock. Lessons show Claude Code in action and cover enhancements with Model Context Protocol (MCP) servers, parallelizing Claude Code and automated debugging. Two more lessons address Computer Use and how it works, and the last one discusses the qualities of agents. The section containing all seven is called "Agents".